Running sandboxed code with Claude Mythos Preview is supported in two places, Microsoft Foundry and the Claude API. The general availability list is longer: besides the Claude API and Microsoft Foundry (hosted on Anthropic), it includes Claude Platform on AWS and Claude Models on Google Cloud (Anthropic managed), with stable status on all four. The feature behind both lists is the code execution tool, through which Claude runs Bash commands and edits files in a container.